**The `memory_version` object**

A `memory_version` object describes one change to a memory, and the beta List Memory Versions endpoint of the Claude API returns a page of them. It has thirteen fields: `id` (a `memver_...` value), `type` (always `"memory_version"`), `created_at`, `memory_id` (`mem_...`), `memory_store_id` (`memstore_...`), `operation`, `content`, `content_sha256`, `content_size_bytes`, `created_by`, `path`, `redacted_at` and `redacted_by`. The `operation` value is `created`, `modified` or `deleted`.